**`error.details.error_code` in Get Bundle Credential**

`error.details.error_code` is the place in the response body where Get Bundle Credential reports its specific error codes, such as `api_key_scope_missing`. Get Bundle Credential is the beta Claude API endpoint that retrieves one credential of a Claude Tag Bundle. Those codes are not its only possible failures: like any method, it can also return the Claude API's general HTTP errors.